**What is PointOne? I saw it listed in the Claude marketplace.**

PointOne is an AI-powered timekeeping and billing-compliance platform built for law firms. Its listing in the Claude marketplace carries the tagline "Timekeeping and firm intelligence." The listing offers a connector, which links Claude to the PointOne workspace of the user who has signed in. With it, Claude can work with a firm's timekeeping material, such as clients, matters, billing guidelines, time entries and timers, within the limits of that user's permissions and the firm's settings.